**Worked Example: A New Sales Hire Uses the Brand Voice Plugin**

Consider a sales team that uses Claude to write emails, proposals and posts. The listing for Brand Voice, a plugin in the Claude marketplace, notes that without shared guidelines every person's output on such a team sounds different. It says the plugin puts the whole team under the same guardrails, which keeps AI-generated content consistent regardless of who is prompting. Suppose this team has installed Brand Voice and already has brand guidelines.

A new hire joins and must produce content right away. According to the listing, this person can generate on-brand content from day one rather than spend weeks shadowing senior teammates to pick up the brand voice.

**A single message.** The hire asks Claude to "write an email". The plugin's brand-voice-enforcement skill is meant for that request, and for others such as "write a LinkedIn post", "create a pitch deck" or "draft a proposal". It applies the brand guidelines to the content being created.

**A larger job.** Later the hire needs a batch of pieces and one long document. Batch generation and long-form content are among the intended uses of the content-generation agent, which applies brand guidelines to specific content requests to produce brand-aligned sales and marketing content.

**A check before finalizing.** The quality-assurance agent validates content, and brand guidelines too, against brand standards. It is meant to be used before output is finalized, and it looks at compliance, consistency, completeness and open question coverage.